**Our engineer maintains our Claude connector but isn't an admin. I figured that means she can never see the observability dashboard. Is there a way around it?**

It depends on your plan. The dashboard, which shows how a connector published in Claude's directory performs and which Anthropic launched in public beta on June 8, 2026, requires Admin or Owner access on a Team or Enterprise plan. On Enterprise there is another route: Owners can delegate access with a custom role that has the Directory management or Libraries permission. An Enterprise Owner could therefore give your engineer such a role without making her an Admin. Anthropic describes that delegation for Enterprise only, so on a Team plan the stated requirement is Admin or Owner access.